The SDK tool runner for the Claude API has a limit that matters for slow tools: async tools are not supported by it. Async tools are the feature that lets a slow tool run in the background while its result arrives later. Because the tool runner can't handle them, the developer writes the loop by hand, and that loop makes its own calls to the Messages API.